**Q: Where do the final token counts land when Claude streams an answer that used web search? Exact JSON please.**

They arrive in the `message_delta` event, just before `message_stop` ends the Messages API stream. Anthropic's example asks Claude Opus 5.6 (`claude-opus-5-6`) about today's weather in New York City with the web search tool enabled, and its `message_delta` carries this `usage` object:

```json
{"input_tokens":10682,"cache_creation_input_tokens":0,"cache_read_input_tokens":0,"output_tokens":510,"server_tool_use":{"web_search_requests":1}}
```

That run closed with 10682 input tokens and 510 output tokens, and both cache fields were 0. The nested `server_tool_use` object holds `web_search_requests`, the number of searches made, which was 1. These figures belong to that one request, so read the values from your own stream.